The data processor role for Claude Models on Google Cloud (Anthropic managed) belongs to Anthropic, which runs the Claude API behind this offering, while Google Cloud handles access and billing. Not all processing takes place inside Google Cloud: some supporting services process data outside it. Anthropic's trust and safety systems are one example of such a service.